**The $50 USD ceiling on Linked billing caps**

$50 USD is both the prefilled amount on the approval page and the highest monthly spend cap a customer can choose for a Linked billing app in certain states. Setting a cap is mandatory then: the page has no **Continue without a limit** option, and removal through the Claude Console is unavailable. In the Claude Platform OAuth beta, these restrictions hold when the app's status is **Testing**, **In review**, or **Not approved**.